**`modelsUsed` on `AgentOutput`**

`modelsUsed` is an optional string array on the `Agent` tool's `AgentOutput` in the TypeScript Agent SDK that lists, in order, the models a subagent used. It is present only when the model was swapped partway through the run. If the run later swapped back to an earlier model, that model is listed again. On the `"async_launched"` variant for background tasks, the array covers the models used before backgrounding. The field requires Claude Code v2.1.212 or later.

```typescript
modelsUsed?: string[];
```